The 5,000-character heuristic in the Claude Cookbook's context engineering notebook splits `tool_result` blocks into two groups when breaking down an agent's context. A body longer than 5,000 characters is treated as a file-read result, and anything else counts as another tool result. Non-string bodies are serialized with `json.dumps` before being measured. In Python:

```python
body = block.get("content", "")
body = body if isinstance(body, str) else json.dumps(body)
key = "File-read results" if len(body) > 5000 else "Other tool results"
```